Engineers on Hana's team complain that their build agent goes silent whenever it starts a long test run. They send follow-up questions, and the agent does nothing else until the tests return.

That is the default for a deployment in the Claude API's beta Managed Agents. The optional `async_tools` parameter of Create Deployment (`POST /v1/deployments`) defaults to `{"type": "disabled"}`, under which the agent waits for the results of its tool calls before resuming work. To let it keep working and respond to messages while tool calls run, Hana creates the deployment with:

```json
{"async_tools": {"type": "enabled"}}
```

The setting applies to each session created from the deployment. One condition matters: with `enabled`, the request gets a 400 if any model that the agent can use does not support async tools.